**Access-denied message in place of a Claude artifact**

An access-denied message where an artifact's content should appear is what someone in a Claude Enterprise organization gets after opening that artifact from an IP address the organization hasn't approved. The message results from IP allowlisting, the Enterprise-only feature that restricts Claude to listed addresses. Externally shared artifacts fall outside this restriction. Anyone who thinks the block is a mistake should contact their IT administrator.